The KoalaFix connector, a shared team memory listed in the Claude marketplace, has ten tools. Their names are `docs_read`, `docs_search`, `open`, `recall`, `remember`, `save`, `settle`, `share`, `verify` and `work`. Together they cover recalling memory, recording and verifying facts, tracking work, listing and settling items, keeping and sharing private notes, and searching and reading KoalaFix's help pages.